# Design note: where extra Claude Code Review runs come from

Spend on Claude Code Review rises with the number of reviews, and several mechanisms can raise that number in a repository. This note goes through four of them, along with one case that adds nothing.

**The starting setting.** **Review runs** is the per-repository option that controls when reviews start. Adding a repository from the admin page leaves it at **After every push**, and no other option runs more reviews. The alternatives are **Once after PR creation** and **Manual (@claude review)**.

**Subscriptions by comment.** In either of those two modes, a developer who comments `@claude review always` opts the pull request into push-triggered reviews, and each later push adds cost. A developer who wants just one review should comment `@claude review`, which creates no subscription. Under **After every push**, `@claude review always` has no effect on per-push cost, as pushes are already reviewed.

**Claude Approvals.** A repository that holds a Claude Approvals policy file doesn't follow **Review runs** alone. Reviews can begin that the setting wouldn't trigger, and automatic reviews can stop.

**PR Steward's pushes.** In repositories where PR Steward pushes fixes, an organization can skip Code Review on those pushes and pay for fewer reviews.

**What adds nothing.** Pushes to draft pull requests and to pull requests from forks don't raise the count, because automatic reviews skip both.